"Only classified documents" is a rule the Claude Office add-in can enforce by turning away files that have no label. The side effect to expect is on uploads: images, CSV and plain text have no way to carry a label, so a rule on `uploaded_file` catches them too and a screenshot gets refused. In `access_policies` this is a presence check rather than a GUID match, written as `{ "type": "mip_label_guid", "exists": false }`.